A green save confirmation can mislead. Picture a developer at a dance studio scheduling app who spots a familiar Amazon S3 bucket in a workspace's settings and wants to reuse it, unaware that a colleague deleted its IAM roles last month.

The bucket is customer-owned storage for Enterprise Frontier Safeguards (EFS), in beta on Claude Platform, and its IAM roles are what give Anthropic access. With the roles gone, the bucket must not be selected for a workspace until they are back.

The save won't always catch the mistake. On Claude Platform on AWS, or when the roles have fixed names such as `anthropic-efs-ingest`, Anthropic skips checking a **Draining** bucket (one that a workspace used before but none uses now) ahead of the save. The save can go through while Anthropic is unable to write. For a CloudFormation setup, redeploying doesn't restore access, so the developer contacts the Anthropic account team first.